In Anthropic's anthropics/financial-services repository, the investment-banking plugin's fsi-strip-profile skill names separate providers for market data and for estimates in a company profile. Market data, meaning price, shares, market cap, net debt, EV (enterprise value) and ownership, comes from Bloomberg, FactSet or CapIQ. Estimates come from FactSet/CapIQ consensus and cover NTM (next-twelve-months) revenue, EBITDA and EPS (earnings per share).